# Decision guide: a Claude Code message did not reach your other session

Claude can send cross-session messages between your Claude Code sessions on one machine. When a message fails to arrive, start by asking which side stopped it.

**Does the text contain `Refusing to send:`?** The sending side stopped it. Claude Code verifies beforehand that the target's inbox socket is the endpoint the message was addressed to, and that verification failed, so nothing went out. When Claude is the sender, the refusal is in the sending session's tool result.

- With `cannot vet reply target`, the target path could not be inspected at all, for example because reading it hit a permission error.
- With `reply target is a symlink`, a symbolic link occupies the socket path and could redirect the message to an endpoint the target never created.
- Usually no action is needed, because the check kept the message from reaching an endpoint other than the addressed session. If the symlink refusal keeps returning for one session, investigate what created a link at its socket path.

**Does the text say the message `was dropped at the recipient session's inbox`?** The receiving side discarded it. Assume the recipient never saw it. Claude Code tells Claude to hold off on resending and to put anything still relevant in one later message.

- If your sessions chat often, ask Claude to send fewer, larger messages, such as one report at the end of a session's work.
- If the reason is `a relay loop between sessions was cut`, type the next instruction into one of the sessions yourself. A message Claude sends in answer to your prompt starts a new chain.

**Unsure which session is involved?** Run `/status` in each session and match its `Peer address` row against the address or socket path in question.